**The five-minute hostname cache in Claude Code**

Five minutes is how long Claude Code keeps a hostname cached after that host clears Anthropic's safety blocklist. Blocked hostnames and failed lookups get no such period, because Claude Code re-checks them as soon as the next request for that host comes. Both rules belong to the domain safety check that the WebFetch tool runs against `api.anthropic.com` before retrieving a URL.